Each time a back end refreshes a Linked billing customer's OAuth tokens, in the Claude Platform OAuth beta, two rules shape the request. The JWT that proves the app's identity, called the client assertion, is loaded from its file on every refresh rather than reused from memory. In Python, with the path in `CLIENT_ASSERTION_FILE`:

```python
Path(os.environ["CLIENT_ASSERTION_FILE"]).read_text().strip()
```

The body carries `grant_type`, `refresh_token`, `client_id`, `client_assertion_type` and `client_assertion`, and it omits `scope`.